**Keep, consolidate, replace or port: a decision guide for code and dependencies**

Several recommendations in Anthropic's "Preparing your security program for AI-accelerated offense" help decide what to do with a given piece of code.

**If several libraries do the same job,** look at consolidating them. Anthropic observes that most large codebases end up with overlaps, for example several JSON parsers or HTTP clients, which widen the attacker's opportunity without adding function. Ask an LLM to read the lockfile, identify overlapping dependencies, and describe what migration and consolidation would look like. Anthropic calls this a one-hour exercise that often pays off.

**If a small dependency scores poorly on the OpenSSF Scorecard,** an automated scorer of dependency security signals, do not continue to rely on it. A low score may reflect a lack of active maintenance. Under the name "AI vendoring," Anthropic suggests considering having an LLM write its own code for the functionality you actually use.

**If you are writing new code,** prefer a memory-safe language. A large share of severe vulnerabilities are memory-safety bugs that do not occur in Rust, Go, or managed runtimes. New C/C++ code should require a justification. CISA, the NSA and the NCSC have published roadmaps that Anthropic calls useful.

**If you hold existing C/C++ code,** a rewrite is not required, although Anthropic notes that AI-assisted rewrites are increasingly viable. For a self-contained C module, LLMs can produce a port to Rust with tests, and a reviewer can validate the equivalence rather than writing the whole thing from scratch.

**If a static analysis (SAST) tool or scanner flags your code,** a frontier model can usually propose a patch. Review remains necessary, but the developer's task becomes "verify a proposed fix is correct," which Anthropic says is faster than "understand the bug and write a fix."